A wine importer has Claude write tasting notes in bulk from a Go backend. The team can submit jobs, wait for them and read the output, but two chores remain unsolved: stopping a run started with the wrong vintage list, and seeing which runs exist at all.

Both are covered by the Message Batches API, which processes Messages API requests asynchronously at 50% of standard prices. In the Claude Go SDK, `client.Messages.Batches` offers more than `New`, `Get` and `ResultsStreaming`. `Cancel` cancels one batch by its ID, and `ListAutoPaging` iterates over existing batches.

```go
canceled, err := client.Messages.Batches.Cancel(ctx, batch.ID, anthropic.MessageBatchCancelParams{})
if err != nil {
    log.Fatal(err)
}
fmt.Println(canceled.ProcessingStatus)

iter := client.Messages.Batches.ListAutoPaging(ctx, anthropic.MessageBatchListParams{Limit: anthropic.Int(20)})
for iter.Next() {
    fmt.Println(iter.Current().ID)
}
if err := iter.Err(); err != nil {
    log.Fatal(err)
}
```